`startPosition` and `maxResults` are the QuickBooks API parameters that the month-end-prep skill in Anthropic's small-business plugin uses for pagination, that is, fetching a long result in several requests. The skill's reference states that the API returns a maximum of 1,000 rows per request. For businesses with high transaction volumes, it tells Claude to paginate with these two parameters and to ask for 500 rows per batch, which stays safely under the limit.